Before quoting a project, a freelance developer has to tell a coffee-roasting company whether its Slack settings for Claude can be read from Python code at all, and where in the SDK to look.

The feature that fits is the Claude Tag API, which exposes Claude Tag's settings records for Slack channels and workspaces. Eligibility comes first: the API is in beta and is available to Claude Enterprise organizations only, so the roaster must be one. The beta header is `experimental-claude-tag-2026-10-21`.

In the Python SDK, the two Slack resources sit under the client's `beta` namespace:

```python
client = anthropic.Anthropic()

client.beta.organization.claude_tag.slack_channels
client.beta.organization.claude_tag.slack_workspaces
```

Each has a `retrieve` method. The one on `slack_channels` takes a `slch_` ID, and the one on `slack_workspaces` takes a `slws_` ID. Both IDs come from filtering the API's lists by Slack's own IDs.